Does the advising model have to differ from the model doing the work? For the beta advisor tool on the Claude API, it does not. Each listed executor (the model in the request's top-level `model` field) has its own model among its supported advisors, with a single exception. Claude Opus 4.6 may consult `claude-opus-4-6`, Claude Sonnet 5.6 may consult `claude-sonnet-5-6`, and Claude Fable 5.2 may consult `claude-fable-5-2`. The exception is Claude Haiku 4.5, which cannot advise itself and needs a different model named in the tool definition.